While moving a Zoom App to new hosting, an operations engineer named Wanjiru comes across a setting for the app's own root address. She searches Zoom Marketplace for a matching field and finds nothing, then wonders whether she can skip it. The setting is `ZOOM_APP_BASE_URL`. The Zoom Apps SDK environment variables reference in the partner-built Zoom plugin, found in Anthropic's knowledge-work-plugins repository, describes it as an internal base URL alias and marks it optional. The reference gives no Zoom Marketplace path for it. Its instruction is "Set to your deployed app origin", so the value comes from wherever the app is deployed. If Wanjiru keeps the variable, she sets it to the origin of the new deployment. She shouldn't confuse it with `ZOOM_APP_URL`, the URL loaded by the Zoom client, which is usually required and comes from Basic Information in Zoom Marketplace.